**Deciding how to supply Node.js for the `claude-code` Dev Container Feature**

The `claude-code` Dev Container Feature from anthropics/devcontainer-features installs the Claude Code CLI, and it needs both Node.js and npm available in the container. There are three routes to meeting that requirement: a base container image that includes Node.js, the Node.js feature added to `devcontainer.json`, or the feature's own attempt to install Node.js automatically. The questions below sort a project onto one of them.

**Does the container already have Node.js?** If it is built on a Node.js image, or if it uses nvm, add the Claude Code feature alone and leave the Node.js feature out. Where nvm comes pre-installed, the Claude Code feature works with the Node.js installation that is already there.

**Is it an ordinary setup with no Node.js yet?** The feature's README recommends, for most setups, naming both features explicitly:

```json
"features": {
    "ghcr.io/devcontainers/features/node:1": {},
    "ghcr.io/anthropics/devcontainer-features/claude-code:1": {}
}
```

**Would you rather let the feature handle Node.js?** It can try, with two conditions to weigh. The automatic install is best-effort, and it works on Debian/Ubuntu, Alpine, Fedora, RHEL and CentOS. Check the base image's distribution against that list before relying on it. The version is also chosen for you: an automatic install brings in a compatible long-term support (LTS) release, Node.js 18.x.